`running` status on a Claude Managed Agents dream does not mean the output store ID is listed yet. A dream, the asynchronous memory-curation job in research preview on the Claude API, clones its input memory store after it starts running. The ID shows up in `outputs` (`Outputs` in the C# and Go SDKs) once that clone is made. For a short while before then, the array can be empty, which is expected behavior.